# How to restrict Claude Console sign-in in Claude Desktop to approved organizations

When Claude Desktop on 3P (the third-party inference setup) uses the Claude API with **Sign in with Claude Console**, each user picks the Console organization that pays for their usage. Claude Desktop 5.11492.0 or later can refuse organizations that you haven't approved.

1. **Update every device.** Versions before 5.11492.0 ignore `enforceConsoleSignInOrgList`, and on Linux they treat it as an error in `managed-settings.json`.
2. **Collect the IDs.** In Claude Console, open **Settings > Organization** for each organization that you allow, and copy its **Organization ID**.
3. **Fill in `forceLoginOrgUUID`.** Use one JSON array that holds those IDs and your Claude organization's ID. The Claude organization's ID doesn't stand in for any Console organization.

   ```json
   ["<Claude organization ID>", "<Console organization ID>"]
   ```

4. **Warn your users.** Versions before 3.1623.0 created a personal API key at sign-in, and anyone whose device still uses such a key must sign in again. Unless `deploymentOrganizationUuid` is set, the app stores sessions and other local data under the organization of the sign-in, so a user who switches organizations may stop seeing earlier data. Setting `deploymentOrganizationUuid` at this point has the same effect. The earlier sessions aren't deleted in either case.
5. **Turn on enforcement.** Set `enforceConsoleSignInOrgList` to `true` in the managed profile that holds `forceLoginOrgUUID`.
6. **Deliver the whole profile at machine level.** That means machine policy (`HKLM`) on Windows and a machine profile on macOS. A limit delivered as user policy (`HKCU`) can be lifted by any user who can write there.